User profile attribution on Microsoft Foundry applies only to deployments hosted on Anthropic. A user profile is the record of one end customer, and sending its `uprof_` ID with a Claude request attributes the request to that customer. Because Foundry lacks the `/v1/user_profiles` endpoints, the profiles are created in a Claude API organization, and the organization holding the Foundry resource is linked to it before any ID is sent.